The anthropics/healthcare repository, home of the Claude for Healthcare plugin, is laid out as follows:

```
healthcare/
├── .claude-plugin/marketplace.json
├── plugins/healthcare/
├── servers/
└── managed-agents/
```

`plugins/healthcare/` is the plugin itself. `servers/` is for customer-hosted MCP server source, runnable with npx/uvx, and `managed-agents/` holds agent.yaml templates for the Managed Agents API. The README adds that servers for customer-private data (FHIR, claims feeds) will live in `servers/` as runnable packages.